**Should I parse the message string to find out why a Claude Admin API project tags call failed?**

Check `error.details.error_code` instead. Errors from the project tags beta (beta header `ce-project-tags-2026-10-09`) use the standard error shape, and many `400` and `403` errors name the cause in that field:

```json
{
  "type": "error",
  "error": {
    "type": "invalid_request_error",
    "message": "tags: every key must name a tag key defined in claude.ai's settings",
    "details": {
      "error_code": "unknown_tag_key"
    }
  },
  "request_id": "req_018EeWyXxfu5pfWkrYcMdjWG"
}
```

Your handler can't assume that the field exists. Most other errors, `404` errors included, have no `details` object, and some `400` and `403` errors arrive with no error code. Test for `details` before reading `error_code`.